A city parks department is automating its trail-condition bulletins with Claude. The developer must file an access request with the cloud administrator, and the form has two blanks: which permission the job's identity needs, and which role would supply it.

For Claude Models on Google Cloud (Google managed), the permission is `aiplatform.endpoints.predict`. The identity that makes the calls receives it through an IAM role that includes it. Agent Platform User (`roles/aiplatform.user`) is one such role, so that is what the developer writes in the second blank; another role containing the permission would also qualify.

The role alone doesn't complete the setup. That same identity also needs Google Cloud credentials. The Anthropic SDK client uses Application Default Credentials, while cURL calls can use a token from `gcloud auth print-access-token`, which requires `gcloud auth login` or `gcloud init` first.